**Fixed budget, or adaptive thinking and effort?**

Some earlier Claude models don't offer adaptive thinking. For those cases, the Claude API lets a request fix the amount of thinking in advance through the `budget_tokens` parameter. That mechanism is called extended thinking, and it is deprecated. The migration path leads away from the fixed number: a request that sets `budget_tokens` is moved to adaptive thinking and effort.